Claude Duet, Anthropic's proactive agent app, draws on the company's framework for trustworthy agents. That framework also guides agents like Claude Code and Claude in Chrome. For credentials, Claude Duet follows the design that Anthropic uses for Claude Managed Agents, with the result that it never directly sees the user's passwords or sign-in tokens.